**I'm new to the organization endpoints in the Claude API. I assumed an Academy Enrollment was one summary record per person, covering all of their Claude Academy courses together. Have I got that right?**

No, the record is narrower than that. In the Claude API's organization endpoints, a single Academy Enrollment pairs one organization member with one Claude Academy course and shows that member's progress in that course. The unit is a member's progress in a particular course, not a combined total for the person.

You can list these records for your organization's members with the List Academy Enrollments endpoint:

```
GET /v1/organizations/academy/enrollments
```

Read each item it lists as one member's progress in one course.